`modal setup` and `modal secret create` are the preparation commands for the Modal tier of the Claude Cookbook recipe "Hosting your agent", which deploys a Python Claude Agent SDK agent. Installation and `modal setup` are a one-time step done in a terminal, because `modal setup` opens a browser and cannot run from a notebook cell. The secret command then creates a secret named `anthropic`, which Modal injects as `ANTHROPIC_API_KEY`.

```bash
pip install modal
modal setup

modal secret create anthropic ANTHROPIC_API_KEY="$(grep ANTHROPIC_API_KEY hosting/.env | cut -d= -f2)"
```